**Is there a reference loop that copes when Claude just stops talking mid-build?**

*Running `claude-opus-5-6` with async tools in Python. Sometimes it calls `wait`, and sometimes it says "tests are running" and ends its turn.*

Both are normal ways for Claude to wait for an async result on the Messages API, and Anthropic's example Python loop covers both. It's based on the program in the docs tutorial "Build an async tool loop".

When Claude calls only `wait` while a call is running, the loop leaves that call unanswered until a result is ready or the time limit passes. When Claude ends its turn with a call still running, the loop doesn't exit. It waits up to 30 minutes for a running call to finish and then sends the late result.